Deactivated organizations stay visible in Claude for Government tenant analytics. On the tenant admin portal's **Analytics** page, which is in beta, they are listed alongside the other organizations, and their usage counts in the totals. Billing accounts on the same page reflect the present: the billing account given for each organization is the one that the organization uses today.